One query across all a company's tools is the idea behind a Claude plugin for locating information spread over wikis, docs, chat and email. It reaches those places through connectors for Microsoft 365, Guru, Slack, Asana, Notion and Jira. In Anthropic's GitHub repository anthropics/knowledge-work-plugins, the plugin's name is enterprise-search.